The Safety Case file in Enterprise Frontier Safeguards (beta) is a JSON object that Anthropic writes to `review-cases/<id>.json` in an Amazon S3 Case bucket to request an investigation of some messages. Timestamps are in UTC, and a later `schema_version` can add fields. `derived_data_object_keys` lists the object keys of any extra files that Anthropic adds, and is empty if there are none.

```json
{
  "schema_version": 1,
  "id": "rvc_01Hq3Zt8KpWv5NcR2yLbXs7D",
  "status": { "type": "open" },
  "created_at": "2026-11-23T18:42:07Z",
  "updated_at": "2026-11-23T18:42:07Z",
  "workspace_id": "wrkspc_01AbCdEfGhJkLmNpQrStUvWx",
  "policy_categories": ["cyber"],
  "enforcement_action": null,
  "transcripts": [
    {
      "item_id": "msg_01XFDUDYJgAACzvnptvVoYEL",
      "object_key": "transcripts/flagged/4da8b33b-8235-3151-ffb5-1e5cc2230505/MESSAGE_SOURCE_PUBLIC_API_SAMPLING_CALL-msg_01XFDUDYJgAACzvnptvVoYEL.json"
    }
  ],
  "derived_data_object_keys": []
}
```